So that the safety classifier would not mistake a workflow script's text for the user, Claude Code 2.1.277 began presenting computed `agent()` prompts to the subagent as text authored by the script. This applies on Bedrock, Vertex and Foundry. A second change on the same providers describes the sandbox as the boundary of what the task was given, which came from switching the Bash sandbox instructions to the first-party wording.